The practice profile of Anthropic's corporate-legal plugin is a plain text file at `~/.claude/plugins/config/claude-for-legal/corporate-legal/CLAUDE.md`, which the user can read and edit directly. It can also be updated through the interview command:

```
/corporate-legal:cold-start-interview --redo
/corporate-legal:cold-start-interview --module [m&a | board | public | entities]
/corporate-legal:cold-start-interview --check-integrations
```

The first line runs a full re-interview, the second adds or refreshes a single module, and the third re-checks what is connected.